**Apart from the matter and contract tools, what else is in LawVu's tool list for Claude?**

Six more tools appear on LawVu's Claude marketplace listing. Two have "article" in their names, `get_article` and `list_articles`. One, `create_task`, corresponds to the listing's statement that users can create tasks without leaving Claude. The remaining three are `add_field_option`, `get_my_profile` and `explain_tool`. LawVu describes itself as the legal operating system for in-house corporate legal teams, and these six sit in the same list as its matter tools, such as `create_matter`, and its contract tools, such as `create_contract`.